**What does `~/.claude.json` reveal about our Enterprise Admin Console connection?**

Claude Code records there where your connection sent requests. The record holds your organization's ID and no credentials. The rest depends on the connection:

- **Cloud provider**: the provider, with its region, project, resource, base URL host, AWS profile, and Amazon Bedrock inference profiles, which can include an AWS account ID
- **Gateway**: the gateway's host
- **Sign-in to a gateway or Amazon Bedrock proxy through your identity provider**: also the identity provider's address
- **In-app Workforce Identity sign-in**: the identity provider's address
- **In-app Entra ID sign-in**: Microsoft's sign-in address with your tenant ID

Sign-in tokens are kept separately, through Claude Code's credential store.